Control identification and test design are the first two parts of a SOX control test workpaper in the layout given by the audit-support skill of Anthropic's finance plugin. Control identification holds the control number or ID, a description (what is done, by whom, how often), the type (manual, automated or IT-dependent manual), the frequency, and the risk and assertion addressed. Test design holds the test objective, step-by-step procedures, the evidence expected if the control is effective, and the sample selection methodology with its rationale.